# Questions and Answers: What ASAPP's Leaders Said About Claude

ASAPP provides AI-driven customer service, including a product called GenerativeAgent, and uses Claude in Amazon Bedrock. Three ASAPP leaders are quoted in Anthropic's case study on the company.

**What was wrong with redacting data before sending it to a model?**
ASAPP's earlier AI provider required redaction, meaning that sensitive details were stripped out of requests and put back into responses. Michael Griffiths, Senior Director, Data Science, said this process introduced errors that affected the quality of ASAPP's AI interactions. His explanation was that the altered text made it harder for the AI to reason correctly and produce appropriate responses.

**What security benefit did ASAPP see in Amazon Bedrock?**
Nirmal Mukhi, VP of AI Engineering, said: "A key advantage of accessing Claude in Amazon Bedrock is the enhanced security." He noted that ASAPP's requests are encrypted end-to-end and never cross the public internet. That lets the company handle sensitive customer data without compromise, which he called essential for its enterprise clients.

**Did anything besides security set Claude apart?**
Alignment did. Gabe Maggiotti, Director of Machine Learning Engineering, said, "We have experienced that Anthropic has better alignment." The case study treated this as a crucial differentiator and contrasted Claude, which it said adhered to defined parameters, with other AI models that might ignore instructions or make problematic assumptions. It does not identify which Claude version this describes.

**How many languages were covered?**
The case study gave the figure of 61 languages, supported without additional training.